To prove that a Managed Agent without a memory store forgets across sessions, a participant tells one session about a talk and a notes link, then opens a second session on the same agent and environment and asks, "What features did they announce at the CMA talk? Give me the go link for my notes." The agent cannot answer. These sessions, "Write test (no memory)" and "Recall test (no memory)", are Sessions A and B of the "Agents that remember" workshop.